For an agent's call to reach your code on a self-hosted sandbox worker, both sides need to know the tool under the same name. Claude Managed Agents (beta) splits the setup accordingly. The worker gets the implementation through registration, and the agent gets a declaration, added beforehand. That declaration is a `custom` entry in the agent's `tools`, and its `name` field is what must match the tool the worker registers.